An editor at a trade magazine wants one agent to split a market report among a researcher, a fact-checker and a writer. Her developer asks what these helpers will have in common and what each must be given separately.

A Claude Managed Agents multi-agent session fits this. One coordinator delegates to a roster of agents, each running in its own context-isolated session thread. All threads share the sandbox, the filesystem and the vault credentials. Tools, MCP and context are not shared, so the writer can read a file the researcher saved but does not see the researcher's context.

MCP servers are agent-scoped, while vault credentials are session-scoped and apply to all threads. The developer must therefore supply a credential for every MCP server used across the agents. Typical patterns are parallelization, specialization and escalation; the magazine's setup is specialization.